**Q: Litigator here. What's actually in the Litigation Legal plugin for Claude?**

Anthropic's Litigation Legal plugin manages matter intake and portfolio tracking, legal holds, demand letters, subpoena triage, chronologies, deposition preparation, privilege logs and brief drafting. It is one of 12 practice-area plugins, which are packages of frequently run legal tasks built around a specific role, that Anthropic released in its "Claude for the legal industry" launch. Like the other eleven, Litigation Legal begins with a short setup interview that learns the team's playbook, escalation chain, risk calibration and house style. It can be installed in Claude Cowork or Claude Code with a click.